**Is everything in the Claude financial services plugin repo written by Anthropic?**

We use S&P Global data and wondered whether they have their own piece in there.

No, part of it comes from partners, and S&P Global is one of them. Alongside Anthropic's core financial analysis plugin and its add-ons, the public GitHub repository includes partner-built plugins from two companies, LSEG and S&P Global. These plugins bring each company's financial data and analytics directly into Claude.

Both names also appear in a second place: the core financial analysis plugin includes MCP connectors, which link Claude to third-party data providers, for LSEG and S&P Global among others. Access to those connectors may require a separate subscription or API key from the provider, so contact your data provider for details.